**A Claude Code subagent can still start without tools**

Leaving a subagent's `tools` list empty doesn't stop the launch in Claude Code; the subagent starts with no tools. The same happens when `disallowedTools` strips out each entry that the list contained. A definition with no `tools` field at all is different, since it gives the subagent every tool available to subagents and is never refused on these grounds. None of these three setups produces the "Agent would be spawned with zero tools" error.